**The three paths in One Framework, Three Roads**

Jamf's "One Framework, Three Roads" governance model sorts AI use cases into three paths. The Express lane covers approved tools like Claude Enterprise and requires no special approval. The Toll Road handles configured use cases, such as custom Skills and MCP connectors, that need documentation and department-level review. The Off-Road path covers fully custom API implementations, which require architecture and security sign-off.